**Question:** I'm designing the result schema for a Claude API eval and trying to keep it lean. Does an "attempts" column earn its place when the retry eventually succeeded anyway?

**Answer:** Keep it, on every row. It does two jobs. First, it lets you exclude retries from latency figures, so a variant that hit more transient errors doesn't look slower than it is. Second, it makes "attempts run versus attempts scored" visible in the data itself. Without the column, the extra calls appear on the bill while the results file shows one tidy row per trial, with nothing to explain the difference between what you ran and what you graded.